Resource files for `ant apply` (`ant` CLI 1.30.0 or later) contain the request body you would send to the Claude API create endpoint for that kind of resource. You may write one as YAML, JSON, or Markdown. Skills are the exception: a skill is a directory with a `SKILL.md` at its root, conventionally under `skills/`, and it is uploaded as one bundle. This YAML is `memory_stores/review-notes.yaml`:

```yaml
name: Review notes
description: Recurring issues and house-style decisions the reviewer has recorded between runs.
```